**Reusing a prompt cache when a Claude Code session resumes in a new process**

Resuming a session in a new process used to mean that one prompt cache in Claude Code was written over again. Version 2.1.281 (September 23, 2026) made it possible to reuse the earlier cache, so the rewrite could be avoided. The cache in question was the one belonging to the permission classifier, the component that reviews actions when a session runs in auto mode.